Extended thinking names the manual `budget_tokens` mode found on earlier Claude models. Claude Opus 5.5 uses a different mode, adaptive thinking, in which the model determines how much to think and the effort parameter steers that decision. Adaptive thinking is always on for Claude Opus 5.5, as it is for Claude Fable 5.2, Claude Opus 5.6 and Claude Sonnet 5.6. Claude Haiku 5.5 is listed only as "Adaptive", without the "always on" qualifier.